**Q: Hook needs the folder my Claude Code session is based in. Claude runs `cd` in the shell all the time. Anything stable?**

Read `session_root_dir` from the hook input. Claude Code 2.1.359, released January 5, 2027, added this field. It holds the folder that the session works from, such as its worktree, and a shell `cd` does not move it.

Suppose a session works from a git worktree and Claude changes into a subfolder to run tests. A hook that fires afterwards still finds the worktree in `session_root_dir`, so it can locate project files from that folder regardless of where the shell has gone. The field needs 2.1.359 or later, which `claude --version` confirms.